A single stage of a vouch pipeline may need an LLM call, a tool invocation or a computation, and its description lives in `pipeline.md`. Something has to read that description, carry out the required work and save the result in JSON form. In the Vouch plugin from the Claude marketplace, the subagent that does this for one stage is `vouch-stage`.